**Writes in plan mode go through `canUseTool`**

In the TypeScript Claude Agent SDK, a write attempted in plan mode is sent to the host's `canUseTool` callback, and this has been true since version 0.3.269 even for a session that sets the flag for skipping permissions. That flag, `allowDangerouslySkipPermissions`, was reduced in 0.3.269 to one purpose: it makes a later switch to `bypassPermissions` possible. Setting it does not keep plan-mode writes away from the callback.